**Tracking active progress tokens in MCP**

Active progress tokens are something that both clients and servers SHOULD track, according to the Model Context Protocol (MCP), version 2026-07-28. A progress token is the string or integer that a client sends as `progressToken` to ask for progress updates on a request, and the server repeats it in each `notifications/progress` message. The recommendation applies to both sides of the connection and is a SHOULD, not a MUST.